Filtering a response down to its useful-looking parts is a mistake inside a Claude Fable 5.2 tool-use loop. This Python filter removes blocks that must be returned with the tool results:

```python
kept = [b for b in response.content if b.type != "thinking"]
```

Return every one of them unmodified, even those with no content. Reasoning from before a model switch is usable as well: a Messages API conversation started on Claude Opus 4.8 retains it on Claude Fable 5.2, which is able to read Claude Opus 4.8 `thinking` blocks.